*More pixels, better results, right? I planned to feed Claude Sonnet 5 the biggest screenshots possible for computer use.*

There is a ceiling, and you don't have to aim for it. Computer use on Claude Sonnet 5 works across resolutions up to a maximum of 2576px / 3.75MP (megapixels). In Anthropic's internal computer use testing, sending images at 1080p provided a good balance of performance and cost, which makes it a sensible starting point instead of the maximum. Lower-cost options with strong performance also exist for particularly cost-sensitive workloads: 720p or 1366×768. Run your own tests to find the ideal settings for your use case, since the 1080p finding comes from internal testing, not from your workload.